Priya maintains a mobile app whose translation files live in a folder next to the repository, at `~/work/translations`. Her settings keep Claude Code's file tools inside the project, so Claude can't open or update those files. She added an allow rule for the folder, and the tools still refused.

An allow rule can't fix this. While `permissions.blockReadsOutsideWorkingDirectories` or `permissions.blockWritesOutsideWorkingDirectories` is `true`, no allow rule lets Claude's file tools through either block. The folder has to become a working directory, one of the directories the session treats as its own. In a running session she types:

```text
/add-dir ~/work/translations
```

Or she adds it when starting Claude Code:

```bash
claude --add-dir ~/work/translations
```

For a lasting change, she lists the folder under `additionalDirectories` in her user settings, `~/.claude/settings.json`. An administrator can list it in managed settings instead.